Whether an Agent Skill gets triggered for a given request is a decision that Claude makes from a small amount of text. A Skill on Claude Platform can bundle detailed instructions, reference files and scripts, yet the trigger decision draws on two metadata fields: `name` and `description`. An author who is refining a Skill should give these fields special care and check that they answer two points plainly, namely the job the Skill performs and the situations that call for it.